Two questions deserve answers before a scientist gives any work to an AI: how the collaboration will run, and which data the scientist is comfortable letting the AI see. Working through them produces personal rules for sharing and a grasp of the different ways to collaborate with AI. In AI Fluency for Scientists, a beta course on Claude Academy, this preparation is covered under the heading "Lay the groundwork".